A developer maintains a recipe-suggestion app and keeps a spreadsheet of the Claude models it calls, with a single column marked "works / broken". That split hides the cases that need planning. Anthropic describes each Claude model with one of four lifecycle states, and the column should hold those instead:

- **Active:** fully supported and recommended for use.
- **Legacy:** receives no more updates and might be deprecated in the future.
- **Deprecated:** still functional but no longer recommended. Anthropic names a recommended replacement and assigns a retirement date.
- **Retired:** no longer available, so requests to it fail.

With these labels, the recipe app's rows sort themselves. An Active model can stay, a Legacy model is one to watch, a Deprecated model needs a migration scheduled before its retirement date, and a Retired model cannot serve requests at all.